**People keep telling me to "replay" when a message thread fails. What does that mean, and which errors is it for?**

Message threads are a Messages API beta (header `message-threads-2026-08-12`). Replaying means sending the full conversation from your own copy, with `system` and `tools`, in a new create request:

```json
"thread": {"type": "create"}
```

It applies to three errors. For the 404 `thread_not_found`, replaying is the fix. For the 400 `thread_already_continued`, you normally continue from the latest response `id`, and you replay when you never received that `id`. For the 400 `thread_continue_in_flight`, you can wait for the other request and continue from its `id`, or replay instead of waiting. Threads are best-effort, so keep a complete history on your side.